**I have a work item in my self-hosted Claude API environment and I want it gone right now, no winding down. Is there an option for that, or am I stuck with the polite shutdown?**

There is an option. The beta Stop Work endpoint has a single body parameter, an optional boolean called `force`. It defaults to `false`; set it to `true` and the work item stops immediately, without graceful shutdown.

```bash
curl https://api.anthropic.com/v1/environments/$ENVIRONMENT_ID/work/$WORK_ID/stop \
    -H 'Content-Type: application/json' \
    -H 'anthropic-version: 2026-10-21' \
    -H 'anthropic-beta: managed-agents-2026-04-01' \
    -H "Authorization: Bearer $ANTHROPIC_API_KEY" \
    -d '{"force": true}'
```

The graceful shutdown step is skipped entirely with this setting, so send it only when an immediate stop is what you want.